Imagine adding a new signing key to your identity provider's key set and forgetting to give it an identifier. For Claude Platform OAuth (beta), the damage goes beyond that key: the whole JWKS (JSON Web Key Set) becomes unusable. The same identifier links each client assertion to its key, because the JWT header has to name a key that exists in the JWKS. If that key states an `alg`, the signing algorithm must be the same one. The identifier in question is `kid`.